**We're weighing three places to run Claude. Will a file ID work in ordinary Messages calls on each?**

*The candidates are the Claude API, AWS and Google Cloud. I don't want our choice of model to decide whether we can upload files.*

It won't. The Files API, which lets you upload a file once and get back a `file_id`, is available with the Messages API on all models on the Claude API, Claude Platform on AWS, and Claude Models on Google Cloud (Anthropic managed). In a Messages request, the `file_id` goes in a `document`, `image` or `container_upload` block. The file type still matters: a model has to support that type. Images work on all current Claude models, while PDFs and files for the code execution tool have their own model support to check.